**Questions and answers about Claude Code 2.1.271**

*Can I use fast mode when my session isn't local?*
Yes, as of 2.1.271, provided your organization allows it. The release brought fast mode to Claude Code Remote sessions, meaning cloud sessions and those on self-hosted runners. Either the host's fast-mode setting or typing `/fast` in the session applies.

*What happens to a dynamic workflow when I reach my usage limit?*
It pauses, then continues automatically once the limit resets. Earlier versions dropped the affected agents.

*Did workflow sizes change?*
Two things changed in 2.1.271. The default dynamic workflow size became small on Pro plans, and the guideline for the medium size went down from 15 agents to 10.

*How do I tell that Claude Code is waiting on a hook?*
Look at the spinner. While a SessionStart, UserPromptSubmit, PreToolUse or SessionEnd hook runs, the spinner says so and shows elapsed time. When a prompt is waiting on a SessionStart hook, Esc cancels it.

*Where did the calendar on the Routines page go?*
Claude Code on the web removed it in the 2.1.271 release. The Routines page on claude.ai/code now has a layout with Yours and Templates tabs and two-column routine cards that show run status.

*Can an admin set allowed domains for a cloud environment from admin settings?*
The same release added a Custom network access option to the Cloud environments editor in admin settings. Its allowed-domains list is the same one that the environment dialog on claude.ai/code offers.